**Missed the MCP Security IG call. Are the notes only somewhere in Discord?**

Look on GitHub. The Security Interest Group (IG) of the Model Context Protocol community posts its meeting notes to GitHub Discussions in the `modelcontextprotocol/modelcontextprotocol` repository, under the category named "Meeting Notes - Security IG". The address is:

https://github.com/modelcontextprotocol/modelcontextprotocol/discussions/categories/meeting-notes-security-ig

Discord serves other purposes for this group. The `#security-ig` channel carries the asynchronous discussion between calls, and the facilitators post the call for agenda there ahead of each monthly call. For the written record of a meeting, use the GitHub Discussions category.